"not available" and "— pending [source]" are the two markers that the alts-brief skill in Anthropic's Claude for Financial Advisors plugin puts in an empty cell of its position and metrics tables. The first means a platform answered and either does not hold the field or did not state it when asked; a line under the table gives the platform's reason. The second means nothing has answered yet, and [source] names what would supply the figure: a platform not yet connected, a `PARTIAL` read, a call that returned an error, a fund document or the advisor.